**Q:** Sizing prompts for Claude Haiku 5.5. I have token measurements from Claude Haiku 4.5 for the same templates. Safe to reuse them?

**A:** No, they will run low. A tokenizer is what splits text into the tokens that get counted, and Claude Haiku 5.5 uses a newer one than Claude Haiku 4.5 did. It shares that tokenizer with Claude 4.7 and later models. Identical text comes out at approximately 30 percent more tokens on Claude Haiku 5.5.

As a rough illustration, a template that measured 80,000 tokens on Claude Haiku 4.5 would land near 104,000 tokens. That would cross the 100,000-token line above which Claude Haiku 5.5 charges its higher prices. The 30 percent figure is approximate, so measure again on the new model.